# Web Access in Claude Cowork: Two Browsers

Claude Cowork gives Claude two routes to the web. One is a browser built into the Claude Desktop app. The other is the Chrome browser a person already uses, reached through the Claude in Chrome extension. On Team and Enterprise plans, an organization has browser controls for Cowork and can enable one route, both routes, or neither.

## The built-in browser

The built-in browser belongs to Claude rather than to the user. It opens in the Claude side panel inside the Cowork desktop app, and nothing has to be installed for it. Its condition is the desktop app itself, which must be open and online for the browser to work.

## Claude in Chrome

Claude in Chrome places Claude inside the user's own Chrome browser. Claude works on the page the person already has open and with the accounts that person is already signed in to. This route does need software in the browser: the Claude in Chrome extension has to be deployed to users' browsers or installed in them.

## Protections the two have in common

The two browsers differ in where Claude works, and they run the same three safety layers:

1. **Per-site permission prompts**, which appear before Claude acts on a new site.
2. **A blocklist** covering high-risk sites.
3. **Safety checks**, which run on every action.

A user who moves from the built-in browser to Claude in Chrome, or the other way, therefore has permission prompts, the high-risk blocklist and per-action checks in either place.